The One Parameter Rule is a key principle of the Parameter Fixation Strategy skill in Anthropic's bio-research plugin: "Fix one meaningful constraint, let others float." It accompanies the principle "Constraints Engender Creativity," which holds that limitations focus resourcefulness. The skill also advises scientists to fix the parameter in which they have an advantage, and, under technique-application match, not to force tools into the wrong problems.